Code that uses Files, Managed Agents, or Messages with a key needs the kind of key made for calling Claude. You find these keys on the Claude Console's **API keys** page, where each is called just an "API key", and their types include personal keys and service account keys. The fuller name, which distinguishes them from the keys used to manage an organization, is Developer API key.